**Is there a mapping from MIME type to content block for Claude Files API uploads? I'm writing a router function.**

There is. When a Messages API request references an uploaded file by its `file_id`, the file's type decides which content block carries the reference, and your router needs three branches.

Send `application/pdf` and `text/plain` to a `document` block. PDFs there serve text analysis and document processing, and plain text serves text analysis and processing.

Send `image/jpeg`, `image/png`, `image/gif` and `image/webp` to an `image` block, which covers image analysis and visual tasks.

Datasets and other files, whose MIME type varies, belong in a `container_upload` block. That block passes the file to the code execution tool for data analysis and visualization.